`trigger` takes a `type` and a `value`, and together they set the point at which `clear_tool_uses_20250919` goes to work. That strategy belongs to context editing, a beta feature of the Claude API that clears old tool results on the server. The value may be expressed in `input_tokens` or in `tool_uses`. Clearing starts when the prompt exceeds the threshold. An edit with no `trigger` uses 100,000 input tokens. This Python edit lowers the threshold to 40,000:

```python
edit = {
    "type": "clear_tool_uses_20250919",
    "trigger": {"type": "input_tokens", "value": 40000},
}
```